**How a timeout turns into a duplicate booking**

Two reservations for one request can happen when a failed call wasn't really a failure. The sequence runs like this: Claude calls an MCP tool to book a room, the backing API stores the booking, and the API times out before its answer arrives. From the tool's side nothing came back, so it reports a failure, and a retry from Claude creates a second booking. This hazard is what makes MCP tools that change data, such as `book_room`, riskier than read-only ones such as `find_available_rooms`.